A bedtime story app shows Claude's story on a tablet as it is written. Its developer reads the raw HTTP stream himself, and his first attempt displays nothing: he took the text from the event that opens the block, where the `text` value was an empty string.

In a Claude Messages API stream (a request with `"stream": true`, answered with Server-Sent Events), generated text arrives in `content_block_delta` events. A delta is an added piece of content. For text, the `delta` object has the type `text_delta` and a `text` field:

```
event: content_block_delta
data: {"type":"content_block_delta","index":0,"delta":{"type":"text_delta","text":"Hello"}}

event: content_block_stop
data: {"type":"content_block_stop","index":0}
```

He appends `delta.text` to the screen whenever such an event arrives. The `index` says which block the piece belongs to, and `content_block_stop` with the same index closes that block, so `{"type":"content_block_stop","index":0}` ends block 0.